Expanding a prompt to the minimum cacheable length is a cost option to consider in Claude prompt caching. It suits a prompt that is reused often and misses the model's threshold by a small margin. Below the threshold, the API bills the prompt as uncached input on each request. Once the prompt reaches it, later requests can read it from the cache, and cache reads cost much less than uncached input tokens, so the total can fall despite the added length.